Rosa runs a three-person translation bureau and spends her Fridays on paperwork. She writes an offer for a new client, turns it into an agreement, works out where each party should sign, and later checks the file that comes back. She would like one tool inside Claude that covers that whole stretch.

The Claude marketplace lists a plugin for this work: "Proposal & eSign Proposals - Automations.app", made by Automations.app. Its listing says that it writes business proposals and marketing proposals, drafts contracts and client documents, and prepares them for e-signature. The listing also says that the plugin plans signature fields and signing order, reviews signed PDFs, and identifies when eIDAS requirements need a closer look. Rosa can get it through the "Add to Claude" link on its marketplace page.